A recipe and meal planning app calls `search_recipes` in nearly every conversation. Its developer wrote a loop that hides every entry in the tool list until needed, which would make Claude hunt for even that everyday tool.

Two rules for the Claude API's tool search tool, available on Claude 4.5 and later models, call for a narrower loop. First, `defer_loading: true`, the flag that keeps a tool out of context until a search discovers it, must never go on the tool search tool itself. Its entry stays plain:

```json
{"type": "tool_search_tool_bm25_20251119", "name": "tool_search_tool_bm25"}
```

Second, the 3–5 most frequently used tools should remain non-deferred. Without the flag they load into context immediately, and Claude can call them with no search beforehand. The developer therefore skips the search entry, `search_recipes` and a few other staples, and defers the rarer tools.